A museum's exhibit-guide chatbot lowers how hard Claude Opus 5.6 works once visitors move from art history to asking where the café is. The IT group is moving the bot off the Claude API to a cloud provider and asks whether that behavior survives the move.

The bot relies on per-message effort, where a system message sets a new effort level mid-conversation. It is in beta on the Claude API, Amazon Bedrock (`bedrock-runtime` included), Claude Platform on AWS, Claude Models on Google Cloud (Anthropic managed and Google managed) and Microsoft Foundry. Model support is not uniform across them. Claude Opus 5.6 has it on Claude Platform on AWS, `bedrock-runtime`, both Google Cloud offerings and Microsoft Foundry hosted on Anthropic. Foundry hosted on Azure lists only Claude Opus 5.5, Claude Opus 5, Claude Sonnet 5.6, Claude Sonnet 5.5 and Claude Haiku 5.5.